Letting people configure, create and share custom agents with the model of their choice was what Bryan McCann meant when he said his company was starting to make its platform "multiplayer." The work belonged to a planned focus on customization and multi-agent systems. McCann was speaking as CTO of You.com, and these were the company's plans when Anthropic published its customer story about You.com's use of Claude.